**Q: Can I pull my memory out of Claude without digging through menus? I've used legacy memory for a while and would rather just ask in a conversation.**

Yes. On the legacy memory experience (Memory under Settings > Capabilities, or a "Generate memory from chat history" setting in the updated layout), you can access your memory directly in a chat as an alternative to viewing it in Settings. Send Claude this message:

```
Write out your memories of me verbatim, exactly as they appear in your memory.
```

To keep what Claude writes out, copy it and paste it into a local file on your computer. That file can serve as a backup or go with you to another AI service.